**Preflight checklist for an OTLP endpoint that will receive Claude API spans**

The Claude API sends OpenTelemetry spans to a *destination*, a setting that holds your observability platform's OTLP endpoint and the credentials for it. Run these checks before you add one. Each check names the delivery error that it helps prevent.

1. **Resolve the hostname.** It has to exist and resolve to a public IP address. When it doesn't, the likely result is "Invalid address". A different message, "Temporary DNS failure", points to a lookup that failed, for example because the hostname's DNS server returned an error.
2. **Confirm that the endpoint is reachable and its certificate is sound.** "Connection failure" means that the API couldn't connect, and "TLS failure" signals a TLS problem, such as one with the certificate.
3. **Measure the response time.** The TLS handshake must finish within 5 seconds, and the response headers must come within 5 seconds. A whole delivery times out after 10 seconds, including any resend. A slower endpoint produces "Timeout".
4. **Find the final URL.** The API doesn't follow redirects. If your URL answers with a `3xx` status, enter the URL that it redirects to, or deliveries fail with "Redirect (status 3xx)".
5. **Clear the API key from your shell.** If you add the destination with the SDK or the CLI on the Claude API, both send `ANTHROPIC_API_KEY` instead of your sign-in or token, and the request can fail.

   ```bash
   unset ANTHROPIC_API_KEY
   ```

6. **List the workspaces to trace.** Spans leave a workspace only when an enabled destination covers it. Once coverage starts, allow up to a minute for that workspace's spans to arrive.